Declaring a tool comes first when a Go program handles Claude API tool use by hand, and the type for that is `ToolParam`:

```go
addTool := anthropic.ToolParam{
    Name:        "add",
    Description: anthropic.String("Add two integers"),
    InputSchema: anthropic.ToolInputSchemaParam{
        Properties: map[string]any{
            "a": map[string]any{"type": "integer"},
            "b": map[string]any{"type": "integer"},
        },
    },
}
tools := []anthropic.ToolUnionParam{{OfTool: &addTool}}
```

After each request, the program looks at `StopReason`, runs the tools in its own code, and feeds `tool_result` blocks back. This pattern is the manual loop.